Insider One is a plugin listed in the Claude marketplace. It lets users query the Insider One CDP and Insider One's APIs by asking in natural language. The listing sums up the plugin in one line: "Query Insider One CDP and APIs using natural language." The marketplace page offers an "Add to Claude" link, and its description refers to the underlying component as Insider MCP.